**`tscc_historical_pricing_summaries` in `/analyze-fx-carry`**

`tscc_historical_pricing_summaries` is the LSEG tool that supplies historical spot context in the `/analyze-fx-carry` command of the LSEG Financial Analytics Plugin. Claude is told to call it for the currency pair's RIC, the identifier used for the pair in this call, with these parameters:

```
interval: "P1D"
tenor: "1Y"
```

From the returned prices Claude assesses the 52-week range, the current position within that range and the trend direction.